Organization webhooks, in beta on the Claude API, can't recover if you delete the customer-managed encryption key that their endpoints depend on from your key management service (KMS). The failures that an unusable key causes all become permanent. These include failed deliveries, failed get and delete requests for dependent endpoints, and failed list requests. You also can't create another organization webhook endpoint. The key concerned is the one used by the default workspace, where Anthropic stores the endpoints.